A business journalist in Oslo is preparing a story on how Norwegian advertising firms have taken up AI, and she wants a large, documented example to anchor it. Anthropic's customer case study on TRY supplies one. It describes TRY as Norway's largest communications group and as the country's leading advertising and marketing group, with 400+ creative professionals. The product TRY uses is Claude Enterprise. The case study files TRY under the professional services industry and gives its location as Europe. According to Anthropic's account, TRY uses Claude Enterprise to turn routine tasks into strategic opportunities so that its creative professionals can focus on work for clients. In her article, the journalist can attribute both the ranking and the headcount to Anthropic's case study.